**Q: Installed the Claude app to our entire Slack Enterprise Grid org. People in one workspace still can't invite @Claude. Why?**

A likely cause is that the app hasn't been added to that workspace yet. **Install to entire organization** is only the first of two Slack actions for Claude Tag on Enterprise Grid. Each workspace still needs the Claude app added before people there can invite and mention `@Claude`. A Slack Org Owner or Org Admin does this from the Slack organization admin dashboard, adding the app to each workspace where people will use Claude. After that, an Owner in your Claude organization pairs the whole Grid with the Grid-wide pairing code, if that hasn't been done already.